Two tasks put through an identical comparison of Claude models can finish on different tiers. Drafting a regulatory response would probably lead a developer to Claude Opus 5, while a two-sentence definition needs nothing beyond Claude Haiku 4.5. In each case the developer asks which outputs are good enough to ship and then takes the lowest-cost model that produced one. That cheapest shippable model is the right Claude model for the task.